# `oauth.enterpriseManaged` in the MCP Inspector

`oauth.enterpriseManaged` is the per-server flag that turns on enterprise-managed authorization in the MCP Inspector. With it on, authorization for that MCP server takes three steps. The Inspector first signs you in at the enterprise identity provider (IdP) configured in Client Settings. It then exchanges the sign-in for an intermediate credential called an ID-JAG, whose audience is the issuer advertised by the resource authorization server. Last, it redeems the ID-JAG at that resource authorization server.